**We give our Managed Agent `write` access to a shared config directory. The server's `auto` check seems smart, so can it stand in for our reviewer?**

No. In Claude Managed Agents, the `auto` permission policy has the server evaluate each call, and a call it determines to be safe executes right away, before any person has seen it. The effects may not be reversible. When a human must look at a tool's calls first, give that tool `always_ask`, which pauses for your approval. The rest of the toolset can stay on `auto`:

```json
{
  "type": "agent_toolset_20260401",
  "default_config": { "permission_policy": { "type": "auto" } },
  "configs": [
    { "name": "write", "permission_policy": { "type": "always_ask" } },
    { "name": "web_fetch", "enabled": false },
    { "name": "web_search", "enabled": false }
  ]
}
```